A procurement analyst has to shortlist support vendors and distrusts a single headline number. He asks what share of tickets real, named clients managed to hand over to AI, and how widely the results vary.

Anthropic's case study on Kodif, a customer support automation platform that runs on Claude in Amazon Bedrock, gives several figures. Trust Wallet automated 90% of its crypto support tickets with Kodif. Halo Collar had 75% of its tickets automated. Across diverse client implementations, the reported range is 65-75% automation.

For his comparison sheet, the analyst should record the 90% as Trust Wallet's result in crypto support, and 65-75% as the broader range for Kodif's clients. Halo Collar's 75% sits at the top of that range. All of these numbers are claims published in Anthropic's case study, and he labels them that way.